A 3P update (Progress, Plans, Problems), as defined by the 3P updates guide in the internal-comms skill of anthropics/skills, is written mainly for executives, leadership and other teammates. The guide describes these readers as people with some context on what the team does, but not a lot. It asks for a very succinct, to-the-point piece of writing that can be read in 30–60 seconds or less.